**Finding what is pending, signed or expired**

Questions about what still awaits a signature, what is already signed and what has expired line up with the tool names `signeasy_list_pending`, `signeasy_list_signed` and `signeasy_list_expired`. Whose turn it is shows up in `signeasy_pending_for_me` and `signeasy_pending_for_others`, while `signeasy_get_pending_details` is named for the details of something pending. These six signing-status tools are listed in the Claude marketplace as part of the Signeasy plugin for Claude.